A retailer's tools team has two internal MCP servers: an inventory server that makes users sign in with OAuth, and a quick prototype that accepts any request. They want both reachable from claude.ai through their Claude Enterprise MCP tunnel. Their OAuth authorization server, which handles sign-in, also sits inside the company network.

Routes, the mappings from names to internal servers, should point only to MCP servers that require OAuth and, if sign-in needs it, to their authorization server. The inventory server qualifies. The prototype should get no route until it requires OAuth.

The authorization server needs its own route for OAuth sign-in through the tunnel in either of two cases: it's inside your network, or its source-IP allowlist blocks Anthropic. The retailer's server is internal, so the team adds two routes, one for inventory and one for the authorization server.